# Pairing session: moving a batch listing script to `AsyncAnthropic`

*Two developers are converting a script that lists Message Batches with the Anthropic Python SDK.*

**Dana:** The old script uses `for batch in client.messages.batches.list(limit=20):`. Does that stop at 20 batches?

**Ravi:** It doesn't. Claude API list methods are paginated, and that loop keeps fetching pages until it has covered all of them. The async version needs `async for`:

```python
import asyncio
from anthropic import AsyncAnthropic

client = AsyncAnthropic()


async def main() -> None:
    async for batch in client.messages.batches.list(limit=20):
        print(batch.id)


asyncio.run(main())
```

**Dana:** Our status screen should show just the first page.

**Ravi:** Then await the list call and keep the page object. Its `data` attribute has that page's batches, and `last_id` is the cursor for the next page.

```python
first_page = await client.messages.batches.list(limit=20)
for batch in first_page.data:
    print(batch.id)
print(f"next page cursor: {first_page.last_id}")
```

**Dana:** And for a "show more" action?

**Ravi:** Ask the page whether another exists, then fetch it.

```python
if first_page.has_next_page():
    print(first_page.next_page_info())
    next_page = await first_page.get_next_page()
```

**Dana:** Only one of those three methods has `await`.

**Ravi:** Right. You await `.get_next_page()`, just as you await the list call. `.has_next_page()` and `.next_page_info()`, which shows the details used to fetch the next page, are called plainly. If we ever go back to the synchronous `Anthropic` client, we delete each `await` and the page-handling lines are otherwise the same.